The Dragonboat plugin for Claude supports roadmap planning, according to its marketplace listing. Under "Products and roadmaps," the listing says teams can "plan roadmaps, with scenarios and ripple effects shown before you commit." The timing is part of the claim: the scenarios and the knock-on effects of a plan are displayed ahead of the commitment.